**Is there a way to stop people picking the highest effort levels for one particular model in Claude Desktop?**

Use `maxEffort`, which Claude Desktop v2.110.0 (2026-09-15) added to entries in the `inferenceModels` managed configuration key. It takes `low`, `medium`, `high`, `xhigh` or `max`. Effort levels above the value are hidden for that model in Chat, Cowork and Code and are never requested, and Code sessions are held to it. With `high`, for example, `xhigh` and `max` disappear for that model.

Check the spelling, because an unrecognized value caps the model at `low`. The cap also holds only on devices running v2.110.0 or later, since earlier releases ignore `maxEffort` and keep offering every effort level.